Tomás is a backend developer asked to add a chat helper to his company's booking site, which is hosted on Google Cloud. He has never sent Claude a message from code, and he doesn't know how to carry a conversation across several exchanges or get replies in a shape his program can read.

His starting point is "Accessing Claude with the API", the first module of the Claude Academy course "Claude with Google Cloud's Vertex AI". It opens with accessing the API, Vertex AI setup and making a request. It continues with multi-turn conversations, system prompts, temperature and response streaming, then covers controlling model output and structured data. The lessons on multi-turn conversations and structured data address his two open questions. Tomás can take the lessons in order and finish with the "Quiz on accessing Claude with the API".